Thirty good CAD variants and 3,000 low-value ones take the same effort to produce when Claude works through a live CAD connection. No natural limit on volume exists there, unlike with something like a file export. The one available safeguard is to ask before starting. For that reason, Claude is told to get the engineer's confirmation of the plan ahead of any generation, a rule written into design-space-explore, the variant-generation skill in Anthropic's Claude for Manufacturing plugin.